A lawyer at a private equity firm spends her mornings on deal agreements and her afternoons fielding questions from colleagues about what a fund's documents allow. She wants to know which parts of this an AI model is actually used for.

According to Anthropic's guide "The AI investment firm", legal counsel at investment firms ask Claude for two things. One is review: Claude goes through trading agreements, deal agreements and side letters. The other is drafting: when the business has a question about fund documents, Claude writes a draft answer, and counsel review it. In the guide's description the draft is prepared for counsel's review, so a lawyer still looks at each answer that Claude drafts about the fund documents.